`SDKMessageOrigin` is the TypeScript Agent SDK type that records the provenance of a user-role message. It appears as the `origin` field on `SDKUserMessage`. Its `kind` takes one of seven values: `human`, `channel`, `peer`, `task-notification`, `coordinator`, `auto-continuation` or `unclassified`. The `SDKResultMessage` for a turn also carries an `origin`, the one that Claude Code assigned, which lets an application tell what triggered that turn.